**Did people at Anthropic read users' sessions to produce the May 2026 Claude Cowork usage numbers?**

No. Anthropic states that no individual session was read by a human analyst for its May 2026 study of Claude Cowork. The data was gathered with a privacy-preserving analysis tool that keeps all user information anonymous, and Anthropic says it worked only with aggregate category-level statistics, such as the percentage of sessions that fell under business process and operations. Sorting the 1.2 million sampled sessions into the study's 20 categories of work was done by an automated system, not by human reviewers.